**Profiling a company for a deal or a pitchbook**

A banker sizing up a possible target or acquirer, or preparing a pitchbook entry, needs a profile built around the transaction. Such a profile covers how the company is positioned strategically, what its segments look like, which business relationships it has and what deals it has done, and it frames value through transaction multiples instead of an investment thesis. Plentiful segment and M&A data often pushes it past one page, so 1-2 pages is the default. S&P Global's tear-sheet skill, part of its partner-built plugin in the anthropics/financial-services GitHub repository, specifies this format as the Investment Banking / M&A Tear Sheet.